**`/rename` and `Ctrl+R` on Claude Code background sessions**

`/rename` and `Ctrl+R` both set a name on a Claude Code session. For a background session, meaning a conversation that keeps running with no terminal attached, that name is kept when the supervisor (the process hosting background sessions) stops and restarts the session's process. The name stays usable from the shell afterward:

```bash
claude --resume <name>
```

Agent view, where background sessions are listed, is in research preview, so its keyboard shortcuts may change.